A local history blogger learns that a photograph he posted on Tumblr last month carried the wrong year and credited the wrong photographer. The post has been shared, and he needs to set the record straight without adding confusion.

For this, the Tumblr Posts Skills - Automations.app plugin offers tumblr-correction-review. The plugin's listing in the Claude marketplace says that the skill drafts accurate Tumblr corrections, clarification posts and community notices with transparent attribution, dates and next actions. His situation touches each of those three elements. Attribution covers who deserves the credit, dates bear on the mistaken year, and next actions cover what happens now. Because the skill also handles clarification posts and community notices, it fits a later occasion when he has something to explain or announce to followers and no outright error to fix.

It is one of the plugin's 14 Agent Skills, added to Claude with the listing's "Add to Claude" link.